**Q: I keep mixing these up. In TRES Finance, FIFO gets rid of my oldest lots first and LIFO my newest, yes? And what's AVG?**

A: Yes, you have them the right way round. Among the TRES Finance cost basis strategies, FIFO stands for first-in, first-out and disposes of the earliest acquired lots first. The tres-cost-basis skill in the TRES Finance plugin for Claude Code describes it as "The most common method." LIFO means last-in, first-out, and it disposes of the most recently acquired lots first. AVG is defined by cost instead of acquisition order: it uses the weighted average cost across all lots. These are three of the six strategies on offer, alongside MAX_GAINS, MAX_LOSSES and FIFO_IMPAIRMENT.